**How do I get Terraform to read an Anthropic workspace's review and storage settings, and what comes back?**

Use the `anthropic_beta_workspace` data source from the Anthropic Terraform provider and put `efs-2026-10-01` in `betas`, the list of values sent in the `anthropic-beta` header. Terraform reads the `inference_data_privacy` attribute only with that value present. The attribute is read-only and has three nested attributes: `human_review`, the workspace's human review setting; `safeguards_storage`, where data retained by Anthropic's safeguards systems goes; and `transcripts_storage`, where copies of transcripts and cases go. `safeguards_storage` is included even without External Storage enabled, while each of the other two has a value only if its feature is enabled.

```hcl
variable "workspace_id" {
  type = string
}

data "anthropic_beta_workspace" "this" {
  workspace_id = var.workspace_id
  betas        = ["efs-2026-10-01"]
}
```